**The `prefix` setting of `secret_store`**

`prefix` is the name prefix that you reserve in your secret manager for a self-hosted Claude Managed Agents server. With a `secret_store` section present, the server writes the secret of each new vault credential (a stored credential that agents use) under that prefix, and its database holds nothing more than a reference. Typical values are `cma-server/prod/` and `cma-server-prod--`. Pick the value once: if you change `prefix`, the server stops finding the secrets that it wrote earlier until you restore the old value.